**Procurement is asking what paperwork covers Enterprise Frontier Safeguards**

*Our procurement lead wants to know which contract documents apply before engineering turns on Enterprise Frontier Safeguards. I told her it's a finished, generally released feature. Was I right, and what should I send her?*

The release status needs correcting: Enterprise Frontier Safeguards (EFS) is in beta. It's available under the agreement your organization has with Anthropic. Examples of that agreement include the Internal use only terms, the Commercial Terms of Service at https://www.anthropic.com/legal/commercial-terms, and the Service Specific Terms at https://www.anthropic.com/legal/service-specific-terms. Send her those two links, mention the Internal use only terms as another example, and label EFS as a beta offering in your summary.